The status of Claude Opus 5.6 at its release on December 21, 2026 was Active (latest). Its lifecycle has a second date: the model, whose Claude API ID is `claude-opus-5-6`, is to be retired not sooner than December 21, 2027. That second date is a lower bound, one year after the release, and not a fixed retirement day.